September 5 can be listed ahead of September 2 and September 6 in a daily report from the beta Usage and Cost Analytics API on Claude Platform. That happens because rows are sorted by size over the entire range, with the biggest at the top, according to the `order_by` metric. For the smallest first, add `order=asc`. For dates in sequence, keep `time_bucket_width` in the request and set `order_by=time`.